Will adding two numbers count the same work twice? A developer at a translation agency faces the question while totaling each linguist's daily activity in a shared glossary project, because the response holds chat figures in two places.

With the project filter on user activity in the Claude Enterprise Analytics API, each day's project activity is counted in one place only. If the user sent a chat message that day in Chat and Cowork unified, which brings Cowork's features into claude.ai chat, all their project activity lands in `chat_cowork_unified_metrics.chat`. Otherwise it lands in `chat_metrics`. Reading both locations captures the activity once, whereas reading only `chat_metrics` misses the unified days.

Three cautions apply. The filter takes classic project IDs only and returns a 400 error for `chan_` IDs. Individual fields can be `null`, meaning not available. The unified object is absent on deployments that do not offer it.